**Is the organization IP allowlist something every Claude API team should turn on? Any downside?**

It's optional, and it suits a specific situation. The allowlist limits the IP addresses that your organization's requests can come from, and an organization admin is the one who sets it up. Among the security measures for Claude Managed Agents (beta), it is worth considering when two things are true: you use the first-party Claude API, and your organization's requests come from fixed public IP addresses that you control.

The downside is lockout. Any address you miss can be locked out, so collect the public addresses of everything that sends your requests before the admin enables the list.